The shared company profile used by the plugins in Anthropic's anthropics/claude-for-legal repository holds nine kinds of information: practice setting, company name, industry, what the company sells, size, jurisdictions, regulators, risk appetite and escalation names. The `product-legal` plugin's `cold-start-interview` skill says these should not be re-asked if the profile exists. Plugin-specific questions, such as playbook positions, review framework, house style and supervision model, stay with each plugin.